The plugin list of a Claude Tag Bundle is always written whole. A Bundle gives Claude tools in the Slack channels and workspaces it's attached to, and the Claude Tag API (beta, for Claude Enterprise organizations only) changes its plugins by replacing the old list with the one you send. Individual entries can't be patched. For an addition, read the list fresh, append the new `plugin_` ID and send everything. For a removal, read the list fresh and send it back with that ID omitted.